**People click our ads and then leave the page quickly, and the ones who stay rarely sign up. I'm new to this, so what do I actually change?**

You are describing two funnel stages, and the performance-report skill in Anthropic's Marketing plugin gives each its own levers. A high bounce rate or low time on page points to the Consideration stage. There, work on landing page content, page speed, content relevance and UX (user experience). A low conversion rate points to the Conversion stage, where the skill lists the offer, the CTA (call to action), form length, trust signals and page layout. The quick exits belong to the first list and the missing signups to the second.